**`extraKnownMarketplaces` in Claude Code: array of URLs or what? Default value?**

It's an object, not an array. In a Claude Code settings file, `extraKnownMarketplaces` maps each plugin marketplace's name to an object. That object holds a `source` object, which says where the marketplace lives, and may also hold an optional `autoUpdate` Boolean. The key is unset by default.

```json
{
  "extraKnownMarketplaces": {
    "acme-tools": {
      "source": {
        "source": "github",
        "repo": "acme-corp/claude-plugins"
      },
      "autoUpdate": true
    }
  }
}
```

Here `acme-tools` is the marketplace name, the `source` object points to a GitHub repository, and `autoUpdate` sits next to `source` rather than inside it. You can leave `autoUpdate` out entirely.